**Our identity provider gave one of our Claude Enterprise RBAC groups a clumsy name. I assume I can just rename it with the API's update call?**

No, not that group. RBAC Groups provisioned by an identity provider have source type `"scim"`, and those groups cannot be modified via the Claude API.

The update call does exist among the beta organization endpoints, and what it changes is an RBAC Group's name:

```
POST /v1/organizations/rbac_groups/{rbac_group_id}
```

Note that the method is POST, sent to the path that includes the group's ID. The restriction is stated for `"scim"` groups. Groups created via the API have a different source type, `"direct"`.